**I wrote really long descriptions for my Claude tools because I figured that's just config and not part of the prompt. Am I paying for that text?**

Yes. On the Claude API, everything in the `tools` parameter counts as input tokens: names, descriptions and schemas. All three fields of this Python definition are counted:

```python
tools = [{
    "name": "get_weather",
    "description": "Get the current weather for a given location.",
    "input_schema": {
        "type": "object",
        "properties": {"location": {"type": "string"}},
        "required": ["location"],
    },
}]
```

Two kinds of content block add tokens as well. A `tool_use` block is Claude's call to a tool, and it counts in both responses and requests. A `tool_result` block carries the output that your code sends back, and it counts in requests.